`mcp__claude-in-chrome__navigate` and `get_page_text` are the tools that REFERENCE-DATA.md, in the fraud-detection skill of Anthropic's healthcare repository, names for the first step after a state Medicaid policy fetch fails. They open the `index` URL from the state's config in Chrome, since that URL usually still resolves. The config's `siteArchitecture` field indicates what kind of site to expect. Afterwards, the config file `state-policy/<st>.json` is updated in place with the new `docs[].url` and a bumped `lastVerified`.